Tomasz works on a Windows laptop and moves between six repositories for a logistics firm's warehouse software. All of them have to reach Claude through the same company proxy, and he doesn't want to repeat the address and key in each one.

Claude Code's user-level settings file suits him, because its values apply to all of a user's projects. On Windows the path is `%USERPROFILE%\.claude\settings.json`, the equivalent of `~/.claude/settings.json`. He adds the base URL and credential of the LLM gateway (the company proxy in front of the model provider) to the `env` block:

```json
{
  "env": {
    "ANTHROPIC_BASE_URL": "https://llm-gateway.example.com",
    "ANTHROPIC_AUTH_TOKEN": "sk-gateway-key"
  }
}
```

The values persist across sessions in every repository. In any of them, `/status` shows which base URL and credential source Claude Code is using.